# Worked example: a release check for an MCP server with tools and skills

A team ships a Model Context Protocol server that exposes a `get_weather` tool, a catalog of skills, and some tools with a UI (MCP Apps). Their release check uses the MCP Inspector CLI, where each `mcp-inspector --cli` run sends one request and exits.

**Step 1: is the server up, and is the tool there?**

```bash
set -euo pipefail

mcp-inspector --cli --config ./ci-servers.json --server my-server \
  --stored-auth-only --method tools/list --format json \
 | jq -e '.result.tools | map(.name) | index("get_weather")' > /dev/null
```

The build stops here if the server is unreachable or the tool name is missing from the list.

**Step 2: are the skills sound?**

```bash
mcp-inspector --cli --config ./ci-servers.json --server my-server \
  --stored-auth-only --method skills/list --verify --require-digests
```

`--verify`, which also works with `skills/get`, applies the SEP-2640 conformance, digest and frontmatter checks and prints a JSON report for each skill on stdout. The team reads the exit code this way:

- `7`: a skill violates SEP-2640.
- `8`: the read bounds ended the run before all skills were checked. `--skill-catalog-max-skills` and `--skill-catalog-max-bytes` set those bounds.
- `9`: a skill advertises no digests. This code comes from `--require-digests`, and without that flag the skill would be marked unverifiable and the run would exit `0`.
- `13`: `skills/list` came back empty, so nothing was verified.

**Step 3: which tools need a UI smoke test?** With `URL` set to the server's HTTP address, `--app-info` marks the tools that have an MCP App, and `jq` keeps their names:

```bash
mcp-inspector --cli "$URL" --transport http --method tools/list --app-info \
 | jq -r 'select(.hasApp) | .toolName'
```